Checking on an analysis that runs for a long time does not require sitting at the original machine: once setup is done, a second computer or the Claude mobile app will do. There is also nothing extra to install. Anthropic listed these conveniences on December 15, 2026, for Claude Science, its research product, after bringing it into Claude on web and desktop.